A sales director has persuaded Ingrid, product owner for a hotel booking system, that group reservations belong in this year's plan. She has a title for the feature and little else, and she doesn't know where to slot it.

The add-item operation of the roadmap-update skill, part of Anthropic's Product Management plugin, covers putting a new feature, initiative or work item on a roadmap. The skill tells Claude to gather seven things about the item: its name, description, priority, estimated effort, target timeframe, owner and dependencies. It then tells Claude to suggest where the item fits based on current priorities and capacity. Ingrid could begin with:

```
/roadmap-update add group reservations
```

She should be ready to say who will own the feature, how much work it is estimated to take, and what it depends on.